Order matters when a client cancels a custom tool call that its code is running: halt the work first, then tell the agent. The message to the agent should state that you stopped the call and whether you know how it turned out. For Claude Managed Agents sessions with async tools (beta), that report is a `user.custom_tool_result` event whose `is_error` field is `true` (Java, PHP: `isError`; C#, Go: `IsError`). The same steps apply to a timeout and to a user's cancellation. If the call still awaits your confirmation, deny it and send no result.